Skill at following instructions and answering questions does not come automatically from initial training on unlabeled text. The Claude Cookbook guide "Retrieval augmented generation" (July 2, 2024) includes an expected answer that explains what separates Claude from a model with only that initial stage, known as a pretrained large language model. Claude received further training and fine-tuning that raised its capability across many kinds of tasks, and one part of that further training was reinforcement learning from human feedback, or RLHF.